**Briefing: What Enterprise Frontier Safeguards Is**

Enterprise Frontier Safeguards, abbreviated EFS, is an offering from Anthropic. Three points describe it: what it combines, where it keeps data, and how it is reaching customers.

*What it combines.* EFS joins two components. The first is zero data retention, usually shortened to ZDR. The second is a set of safeguards for detecting misuse, which Anthropic describes as "state-of-the-art." That wording is Anthropic's own characterization. The defining feature of EFS is the pairing, since a customer with EFS gets zero data retention together with misuse detection in one offering.

*Where the data is stored.* Anthropic explains that EFS works by storing data in cloud infrastructure that the customer controls. Anthropic does not control that infrastructure. Data is therefore still stored under EFS, and the customer is the party in control of the cloud environment that holds it.

*How it is being released.* EFS is rolling out in phases, and the rollout is directed at eligible customers. Both conditions apply. Access is tied to eligibility, and the release proceeds in stages rather than reaching every eligible customer at the same moment.

A one-sentence summary for a colleague would read as follows: Anthropic's EFS pairs ZDR with safeguards for detecting misuse, stores data in customer-controlled cloud infrastructure, and is arriving for eligible customers through a phased rollout.